**Faster output works on a laptop but not on the server**

After deploying her agent service to a container, Sofia found that fast mode was off, although it worked during local development with the same account.

Her service uses the TypeScript Agent SDK, where `fast_mode_disabled_reason` on `SDKResultMessage` (Claude Code v2.1.219 or later) names the check that blocked fast mode. Several codes point at the environment or at the availability check:

- `network_error`: the availability check failed to reach `api.anthropic.com`.
- `pending`: the availability check hasn't finished yet.
- `unknown`: Claude Code couldn't work out availability.
- `not_first_party`: the provider this session uses doesn't offer fast mode.
- `disabled_by_env`: `CLAUDE_CODE_DISABLE_FAST_MODE` is set, or the model's region on Google Cloud's Agent Platform has no fast mode.

Logging the field from the container tells Sofia whether to inspect network access, the provider, the region or an environment variable.